Preparing an outbound demand letter takes two steps in Anthropic's Litigation Counsel Plugin, whether the letter concerns payment, breach, cease-and-desist, employment separation or preservation. Pre-drafting context is collected first, through `/litigation-legal:demand-intake [title]`. A `.docx` letter and a post-send checklist follow, drafted from the intake with an FRE 408 (Federal Rule of Evidence 408) / privilege gate applied, and the command that produces them is `/litigation-legal:demand-draft [slug]`.